The computer use tool, which gives Claude screenshots plus mouse and keyboard control of a desktop, is not currently offered in Claude Managed Agents. It is used through Messages API requests, where `{"type": "computer_toolset_20260801"}` goes in the `tools` array and your application executes the resulting calls in an environment that you control.